A game studio's backend developer reaches Claude through Google Cloud and has to repoint the collector that gathers the studio's traces. He knows the usual path, `/v1/organizations/telemetry_destinations/{destination_id}`, but not what should come before it for his Google Cloud project.

On Google Cloud (Anthropic managed), Update a Telemetry Destination from the beta Claude API lives under the project. The normal API path is appended after `/locations/global/claudeOrganization/invoke`:

```
https://claude.googleapis.com/v1/projects/$ANTHROPIC_GOOGLE_CLOUD_PROJECT/locations/global/claudeOrganization/invoke/v1/organizations/telemetry_destinations/$DESTINATION_ID
```

`/v1/` appears twice, once before `projects` and once before `organizations`. The location segment is `global`, and `$DESTINATION_ID` is the `tdst_...` ID of the telemetry destination, the OTLP/HTTP endpoint that receives OpenTelemetry spans. He POSTs a new `endpoint_url` to this URL. A change of hostname or port removes every registered header, so he sends the new endpoint's `headers` in the same request. If `traces.endpoint_url` is set, it must move to the new hostname and port or become `null`.